A developer runs a language-tutoring chat app that rewrites the system prompt on every turn to include the student's latest score. After the model ID changes to Claude Opus 5.6, the second message of each lesson fails with a 400 error saying "bound to a different conversation."

The cause is the prefix check in the Messages API. Claude Opus 5.6 needs conversations to be append-only, meaning new content goes at the end and earlier content stays as it was. Whenever a request sends a thinking block back, the API verifies that everything ahead of that block is unchanged: the `system` prompt, the `tools`, and the preceding messages. A request that fails gets the 400 error by default.

The tutoring app's rewritten prompt changes that prefix. The fix is to leave `system`, `tools` and past messages alone, and to deliver each new score in content appended to the conversation.